Editing request code finishes only part of the move from Claude Haiku 4.5 to Claude Haiku 5.5 for some teams. If the organization has committed capacity on the older model, someone has to plan capacity for the newer one independently, ahead of the cutover. The reason is Priority Tier: a commitment can exist on Claude Haiku 4.5, but the tier is unavailable on Claude Haiku 5.5.